**A web app still calling the old address**

A junior developer moves the API of a demo from Anthropic's anthropics/commerce-agents repository to another port. He updates a setting, yet the storefront he already has running keeps calling the previous address.

The setting that matters is `NEXT_PUBLIC_API_URL`, read in `<app>/lib/api.ts`. It tells a web app where to send its requests and defaults to `http://localhost:<API_PORT>`. When a demo is launched with `run_demo.py`, the script sets it to the port the API came up on.

Timing explains his problem. The API reads its variables at startup, while a web app takes `NEXT_PUBLIC_` values when it is built or when its dev server starts. An app that is already running keeps the value it began with. He sets the new URL, then restarts the dev server or rebuilds the app.